A PHP agency runs two jobs on Claude Opus 5.6: an agent that upgrades clients' plugin code, and a grant-proposal drafter set to the `max` effort level. Both inherited a small output cap from an older project, and both sometimes stop before finishing.

The cap is the Messages API's `max_tokens`, spelled `maxTokens` in PHP and Java and `MaxTokens` in C# and Go. Claude Opus 5.6's thinking counts toward it, so a low value can cut off a long turn.

The recommended starting points are 128,000 for agentic coding, or 64,000 for other work at `xhigh` or `max` effort. For the agency, that means `maxTokens` of 128,000 on the plugin agent and 64,000 on the proposal drafter. At limits that high, the response should be streamed, so both jobs also switch to streaming.